**Q: Claude Platform on AWS: how do I control where in the world the model runs?**

Use the `inference_geo` parameter. It pins inference, the step in which the Claude model processes your input and generates output, to a specific geography. You set it for each request, so include it on every call whose inference location you want pinned.

On Claude Platform on AWS, Anthropic operates inference and uses AWS infrastructure for it, although for workspaces created before September 18, 2026, 00:00 UTC, inference might run outside AWS. The `inference_geo` request parameter is how you specify the geography.